Ngozi leads the platform team at a travel company. The Claude Enterprise admin's first plan gave Claude Code to all twelve groups, so she now has twelve setup tasks, most of them for teams that have never opened a repository.

Those tasks exist because Claude Code runs inside the engineering environment and carries a boundary configuration. In its managed settings, the platform lead defines which files, commands and network destinations it can reach for each group.

The "broad first, specialized where needed" approach removes the wasted work. General-purpose surfaces (places where members use Claude) are where most members get their first value, so every group gets those. Holding the specialized surfaces back keeps the organization from configuring boundaries for groups that would never use them. The admin revises the plan so that Claude Code goes only on the two engineering groups' roles, and Ngozi configures two groups.